**Q: I handle audits. With the HIPAA configuration applied, can I review members' Claude Code and Cowork sessions through the Compliance API, and how far back?**

You can, provided the Compliance API is turned on for your organization. On a HIPAA-ready Claude Enterprise plan with the HIPAA configuration applied, Claude Code (local mode) and Cowork (local mode) sessions are available there and remain readable for up to 30 days. This access is covered under Anthropic's Business Associate Agreement (BAA). One exception affects Claude Code: its sessions aren't captured in the Compliance API while your organization has zero data retention (ZDR) for Claude Code.